A language school's PHP portal lets Claude search lengthy course syllabi. The developer has decided to assemble each tool answer herself so she can mark it for caching, and she needs the exact shape of that answer.

Using the tool runner in the Claude PHP SDK (beta), she iterates the runner, picks out every `BetaToolUseBlock` (a tool call from Claude) in the message content, runs the tool and builds an array with four keys:

```php
foreach ($runner as $message) {
    $toolResults = [];
    foreach ($message->content as $block) {
        if ($block instanceof \Anthropic\Beta\Messages\BetaToolUseBlock) {
            $toolResults[] = [
                'type' => 'tool_result',
                'tool_use_id' => $block->id,
                'content' => $searchDocuments->run($block->input),
                'cache_control' => ['type' => 'ephemeral'],
            ];
        }
    }
    if ($toolResults !== []) {
        $runner->pushMessages(
            ['role' => 'assistant', 'content' => $message->content],
            ['role' => 'user', 'content' => $toolResults],
        );
    }
}
```

`$searchDocuments` is her syllabus tool, and `cache_control` enables prompt caching. This manual route is needed because the PHP runner offers no callback for editing its own results.